**"Flow feels confusing" in interactive command troubleshooting**

"Flow feels confusing" is the last of three troubleshooting entries in the interactive-commands reference of the command-development skill, which belongs to Anthropic's plugin-dev plugin. The flow is the sequence of questions that a Claude Code slash command asks through the AskUserQuestion tool. For a sequence that confuses users, the entry recommends four changes: reduce the number of questions, group related questions, add explanation between stages, and show progress through the workflow.